**Possible values of `type` in a batch deletion response**

*I'm defining a typed model for the response I get when deleting a Message Batch in the Claude API. How many values should I allow for `type`?*

Just one. In the `DeletedMessageBatch` object that `DELETE /v1/messages/batches/{message_batch_id}` returns, the `type` field names the deleted object type, and for Message Batches its value is always `"message_batch_deleted"`. That string is also the field's default. You can model it as a fixed literal:

```json
"type": "message_batch_deleted"
```

The rest of the object consists of two strings, `message_batch_id` and the deprecated `id`, which always hold the same value, the ID of the deleted batch.